# Worked example: a refused connection, then a CI alert in Claude Code

Priya is testing a one-way channel, an MCP server that pushes events into her Claude Code session (research preview). Her Bun server, `webhook.ts`, listens on port 8788 and forwards each POST like this:

```ts
await mcp.notification({
  method: 'notifications/claude/channel',
  params: {
    content: body,
    meta: { path: new URL(req.url).pathname, method: req.method },
  },
})
```

Her project's `.mcp.json` holds `{ "mcpServers": { "webhook": { "command": "bun", "args": ["./webhook.ts"] } } }`. She doesn't start the file herself, because Claude Code reads that config at startup and spawns the server as a subprocess, which opens the listener automatically.

With the session started by `claude --dangerously-load-development-channels server:webhook`, she runs this in another terminal:

```bash
curl -X POST localhost:8788 -d "build failed on main: https://ci.example.com/run/1234"
```

The command fails with "connection refused", which means that the port either isn't bound yet or is held by a stale process from an earlier run. `lsof -i :8788` shows a leftover process, so she ends it with `kill` and restarts the session.

On the retry, her terminal prints `← webhook: build failed on main: https://ci.example.com/run/1234`. That line is only a summary. Claude's context receives the full tag:

```text
<channel source="webhook" path="/" method="POST">
build failed on main: https://ci.example.com/run/1234
</channel>
```

Claude begins reading files and running commands in the session. Since the channel is one-way, it sends nothing back through the webhook, and Priya would need to expose a reply tool to change that.